An account executive has room for one more target this quarter and asks Claude whether a mid-sized retailer is worth pursuing. He wants an answer he can defend to his manager.

Fit questions like this are handled as combined reasoning in the account-research skill of the Common Room plugin, part of Anthropic's knowledge-work-plugins repository. Claude fetches the account's data and then reasons over it. The skill has it compare the account's size, industry, tech stack and hiring to the ICP, meaning who the user's company sells to, taken from the company context (what the company sells and to whom). It also notes timing signals: funding, trial status or an activity spike.

Each conclusion must say which returned values it rests on. When the manager asks why the retailer looks promising, the executive can point to the specific figures.